**Planning a document pipeline on the Claude API: which features can be stacked**

An engineer designing a contract review job might want cached documents, token counts, batched requests, schema-bound JSON and quoted evidence all at once. On the Claude API, prompt caching, token counting and batch processing can each be used with quoted evidence. Schema-bound JSON cannot, because a strict JSON schema leaves no room for citation blocks mixed in between pieces of text. The incompatible pair is structured outputs, which supplies the schema, and citations, which supplies the evidence.